The "State of Electronic Music" report, in the edition that Audience Strategies produced with Claude's help, drew attention from government. Anthropic's case study says that edition was directly cited in three local authority nightlife strategy documents. It was also referenced in parliamentary discussions on cultural spaces. The team had never before seen that level of governmental engagement with its report.